**A half-finished bulk disconnect**

Most cancellations at a grant-writing service take one call that names the departing customer's profile. One cancellation returned an error, although the ID was well formed.

At the revocation endpoint of Claude Platform OAuth, which is in beta, `user_profile_id` ends all of the app's connections on one user profile. When the profile has too many connections for one request, the endpoint answers with `invalid_request`. That refusal doesn't mean that nothing happened, because the request might already have ended some of them.

The service ends the rest by sending each `connection_id` (an `ocon_` ID such as `ocon_01HV9Z`) to `https://auth.claude.com/v1/oauth/revoke`, one ID per request, with client authentication in the body. A connection that has already ended returns HTTP 200 with an empty `revoked_connection_ids` list. The IDs come from the `authorization_code` grant's response, so the service should store them at link time.